**Q: My task is hard and quality comes first. How do I pick a Claude model now and still bring costs down later?**

Use the capability-first approach, which starts with a highly capable model and optimizes for efficiency afterward. Implement with Claude Opus 5.6 (`claude-opus-5-6`). Next, optimize your prompts using Anthropic's prompting guidance for Claude Opus 5.6, and evaluate whether performance meets your requirements. The savings come as you refine the workflow: try a lower effort level, or try a more efficient model. Effort is a parameter, supported by several Claude models, that trades intelligence for speed and cost. This order suits complex tasks where intelligence matters most.